**Claude in Chrome: actions aren't working correctly**

Claude in Chrome is the browser extension through which Claude interacts with webpages. When its actions don't work correctly, there are three fixes to try. Make sure Chrome is on its latest version. Disable other extensions that might interfere with webpage interaction. Refresh the page and start the task again.